**Setup token replacement in four ordered steps**

Setup token replacement handles a token that is missing, or that setup failed with, on a Claude Enterprise MCP tunnel (release 3.0.0 or later if it's a research preview tunnel):

1. Get a setup token from an Owner or Primary Owner.
2. Store it. Only the Helm instructions have this step, because setup prompts for the token on Docker Compose.
3. Run setup.
4. Revoke the token, after setup passes.

If the new token produces the same failure as the old one, contact your Anthropic account team.